**We export Claude Code telemetry through OpenTelemetry and also log from hooks. What can I join the two on?**

Use `prompt_id`. It is one of the common fields in the JSON that Claude Code passes to hooks, and it holds a UUID for the user prompt being processed at that moment, for example `"550e8400-e29b-41d4-a716-446655440000"`. The value matches the `prompt.id` attribute on OpenTelemetry events, so writing it into your hook's log lines lets you correlate hook output with telemetry.

Make your logger tolerate a missing key, because `prompt_id` is absent until the first user input. A hook that fires before anyone has submitted a prompt has no value to record.